A new chief financial officer wanted to show the board what the company did, above the level of individual transactions, to keep its reported numbers reliable. He asked his team which company-wide practices counted as controls at all.

Several of them appear in the audit-support skill of Anthropic's finance plugin as examples of entity-level controls, which the skill defines as broad controls working at the organizational level across multiple processes. Its list includes tone at the top together with the code of conduct, the risk assessment process, the audit committee's oversight of financial reporting, and the internal audit function and its activities. The CFO's team could document each of these four as an entity-level control in its SOX 404 work. Any resulting assessment should go to qualified financial professionals for review, since the skill assists with SOX workflows but offers no audit or legal advice.